Silently skipping the search of related word families is not permitted in a first-pass trademark clearance, even when no search connector exists. In that case Claude must disclose the missing connector and hand the families forward as input for a full professional search. Where a trademark search tool is connected, each confirmed family gets its own exact, phonetic and (if relevant) foreign-equivalent translation search, and hits join the Similar Marks table marked `Adjacent family`. Both paths are set out in the `/ip-legal:clearance` skill from Anthropic's claude-for-legal repository.